Open source clearance requests usually arrive through a ticketing system. Pasting a ticket or describing a request works with no connector, though requests are then handled singly. Linking Jira, Linear or Asana, as described in `CONNECTORS.md` at the root of the claude-for-legal repo, allows incoming requests to be monitored, clearance status to be tracked across them, and replies to be posted in the ticket: a flag for missing information, a request for the repo link, or the license-family classification. These capabilities belong to Anthropic's `oss-review` skill in the `ip-legal` plugin.